An AWS access key ID, secret access key, session token, region and workspace ID all go into the curl command that fetches an external key config by ID on Claude Platform on AWS. The region appears twice, in the hostname and in the SigV4 signing string:

```bash
curl https://aws-external-anthropic.$AWS_REGION.api.aws/v1/organizations/external_keys/$EXTERNAL_KEY_ID \
    -H 'anthropic-version: 2026-10-21' \
    --aws-sigv4 "aws:amz:$AWS_REGION:aws-external-anthropic" \
    --user "$AWS_ACCESS_KEY_ID:$AWS_SECRET_ACCESS_KEY" \
    -H "x-amz-security-token: $AWS_SESSION_TOKEN" \
    -H "anthropic-workspace-id: $ANTHROPIC_AWS_WORKSPACE_ID"
```

This signed request is the AWS form of the Get External Key endpoint.